A university librarian is writing a short guide to research add-ons that faculty might use with Claude. For each entry he records what it lets Claude do, and he wants the exact names so that the guide matches what colleagues will find on the page.

For Scite, the entry is brief. The Scite listing in the Claude marketplace has a "Tools" heading, and under it appears a single name:

```
search_literature
```

The librarian writes the identifier exactly that way, in lowercase with an underscore between the two words. He notes that `search_literature` is the one tool the listing names, and he adds the listing's own description of the product: Scite delivers answers grounded in peer-reviewed research that users can verify. He finishes the entry with the address, claude.com/marketplace/plugins/scite, where faculty can add Scite to Claude.